Engraving can't be undone, so a trophy shop's developer is wary of what happens after a power cut. Three jobs from the agent show no result, and one of them may already be cut into brass.

A client reconnecting to a Claude Managed Agents session with async tools (beta, header `managed-agents-2026-04-01`) checks its pending calls against its own record of the calls it started. A recorded call is never started again. The client sends its result once it has one, or, if the work was lost, an error result saying that the outcome is unknown. The remaining calls are then answered. A custom tool call that the shop allowed before the outage still shows `ask` as its `evaluated_permission`, so the client runs it and returns a `user.custom_tool_result` without confirming a second time.